Dragging one slider and watching three panels respond at once can make a mechanism clear. That is what a student got after asking Claude why a planet can't just go fast for its whole orbit: three connected views of the same mechanism, driven by one control, with the speed-distance trade-off running in each simultaneously. Sliders and draggable parts like these are features that Claude's inline visuals can include.